Prompt injection defense for the computer use tool has two layers from Anthropic. First, the model, for example `claude-opus-5-6`, is trained to resist commands planted in content. Second, classifiers automatically scan what the tool returns, such as screenshots; when they flag a potential injection, they steer the model to check that the instruction really came from the developer before acting. A dedicated VM or container, a domain allowlist and human confirmation remain important with both layers in place.